# Troubleshooting: a memory store lookup on Amazon Bedrock does not return the store

When a request to retrieve a Managed Agents memory store on Amazon Bedrock (a beta API) does not give back the expected object, compare each part of the request with the endpoint's definition.

**Is the method right?** Retrieval is a `GET` request.

**Is the path complete?** The Bedrock path is `/anthropic/v1/memory_stores/{memory_store_id}`. It opens with the `/anthropic` segment, and `memory_stores` is plural and written with an underscore.

**Does the host include a region?** Anthropic's example request goes to the regional host `https://bedrock.$AWS_REGION.amazonaws.com`. Host and path together form this URL:

```
https://bedrock.$AWS_REGION.amazonaws.com/anthropic/v1/memory_stores/$MEMORY_STORE_ID
```

If `AWS_REGION` or `MEMORY_STORE_ID` is unset in the shell, the URL comes out with a piece missing, so print both variables before running the command.

**Is the last segment a store ID?** The only path parameter, `memory_store_id`, takes the store's ID as a string. A value that lacks the `memstore_` prefix is not in the form of a memory store ID.

**Are the header names spelled correctly?** The endpoint accepts two Anthropic headers, and both are optional. The first, `anthropic-version`, takes a string. The second, `anthropic-beta`, takes an array of AnthropicBeta values.

A successful lookup answers with status 200 and a `BetaManagedAgentsBedrockMemoryStore` object that describes the store.